**Watching what changes between sessions**

Renewal deadlines, newly signed deals and playbook deviations keep moving when no one is actively working a matter. Three agents cover them without being invoked: renewal-watcher, deal-debrief and playbook-monitor. They differ from slash commands like `/commercial-legal:renewal-tracker`, which run only when a user calls them during active work. This division between scheduled agents and interactive commands is part of the design of Anthropic's claude-for-legal Commercial Counsel plugin.